**One of our Claude Managed Agents sessions is already running, and I've noticed it has no spending limit. Which Rust call attaches one now?**

No call does, because a budget can't be added once a session has been created. The limit has to be part of the creation request. In the Anthropic Rust SDK, where these beta methods sit under `client.beta()`, chain `.budget(...)` onto `SessionCreateParams` before you call `create`. The amount is in cents, so `"1000"` means $10.00:

```rust
let cap = BetaMonetaryAmount::builder().amount("1000").currency(BetaCurrency::Usd).build();
let params = SessionCreateParams::builder()
    .agent(&agent_id)
    .environment_id(&environment_id)
    .build()
    .budget(BetaManagedAgentsBudget::limit(cap));
let session = client.beta().sessions().create(params).await?;
```

Here `agent_id` and `environment_id` are the stored IDs of an existing agent and environment.